Cloud sandboxes inherit their HIPAA status from Claude Managed Agents as a whole. Managed Agents, which is in beta, is not eligible for HIPAA, and that status applies to every one of its sub-features. The containers that sessions get from a `type: cloud` environment are part of Managed Agents, so they are not HIPAA eligible either. The HIPAA status carries no listed exception.